Volunteers at a dosing unit keep asking the nurse manager whether they can have their morning coffee or a beer the night before. She wants the protocol to settle it. Section 5.3 Lifestyle Considerations of the NIH-FDA Phase 2/3 clinical trial protocol template, in the clinical-trial-protocol skill of Anthropic's anthropics/healthcare repository, offers customizable example text. Participants are asked to abstain from caffeine- or xanthine-containing products, such as coffee, tea, cola drinks and chocolate, for "[x hours]" before the start of each dosing session, a number that the writer fills in. For alcohol the example gives a figure: 24 hours before the start of each dosing session. Both restrictions last until after collection of the final pharmacokinetic (PK) and/or pharmacodynamic sample.